**Q: In the Anthropic TypeScript SDK ecosystem tests, which versions of the SDK's own dependencies end up installed in each small project?**

Every project gets the versions that the repository's root `pnpm-lock.yaml` pins. The runner works on a temp copy of the project and installs in two steps: a frozen install from the project's lockfile, followed by adding the SDK tarball `../.pack/anthropic-ai-sdk.tgz`.

Between those two steps, the runner edits the temp copy's `package.json`. It overrides the SDK's own dependencies with tarballs of the copies found in the repo's `node_modules`, and those overrides are what give each project the pinned versions.